**Q: We just rolled out Claude for Work. Does it use our employees' location, and can we turn that off?**

Partly. On Anthropic's commercial products, such as Claude for Work and the Anthropic API, location data serves two separate purposes, and only one of them has an off switch.

The first purpose is optional: location can improve product features like web search, for instance when someone asks Claude for local results. Administrators can disable this, and so can individual team members for themselves.

The second purpose is mandatory. Anthropic infers a coarse location for security and anti-abuse reasons, and neither an administrator nor a team member can toggle that off. Turning off the optional use leaves the mandatory use in place.